A threshold check built on input and output tokens alone can fire late once cache breakpoints are in play, because everything up to the final breakpoint is missing from `usage.input_tokens`. That matters for Claude API on-demand compaction (beta `compact-2026-09-04`), where the conversation must still fit the context window when the summary is requested. Either send the same messages to the token counting endpoint, or extend the sum with the two fields that report the cached portion, `cache_creation_input_tokens` and `cache_read_input_tokens`.